**Support reply: "Our Claude Mythos responses get cut off. Where on AWS can they resume?"**

Thanks for the details. The feature that fits is Resumable Messages, currently in beta on the Messages API. When a long response stops at `max_tokens`, at the server timeout, or with `pause_turn`, the API can pause the turn and return a resumption token. Your client sends the complete blocks back with the token, and Claude continues from where it stopped.

You run three Claude Mythos versions, and each one has a different answer on AWS.

**Claude Mythos 5.2.** Use Amazon Bedrock (bedrock-runtime). It is the single AWS option listed for this model. Send the requests with InvokeModel, because Converse isn't supported for the feature.

**Claude Mythos 5.1.** You can choose between Amazon Bedrock and Amazon Bedrock (bedrock-runtime). No other Claude Mythos version is listed on both. If you pick bedrock-runtime, the same InvokeModel requirement applies.

**Claude Mythos 5.** Use Amazon Bedrock. The model is absent from the beta's lists for bedrock-runtime and for Claude Platform on AWS.

You also asked whether one offering could host all three versions. None is listed for all three. Amazon Bedrock covers Claude Mythos 5.1 and Claude Mythos 5, bedrock-runtime covers Claude Mythos 5.2 and Claude Mythos 5.1, and Claude Platform on AWS lists no Claude Mythos model for Resumable Messages. To use a single offering, drop either Claude Mythos 5.2 or Claude Mythos 5 from the set.

Two conditions are easy to mix up. The ban on Converse is noted for bedrock-runtime alone. The AWS GovCloud exclusion is noted for both Bedrock offerings, so none of the three Claude Mythos versions has a listed route to Resumable Messages in AWS GovCloud through either one.